**Q: For science lessons in the `k12-lesson-plan-creation` skill, I figured the teacher half of `shared.anchor_task` holds the explanation of the phenomenon, so I can deliver it at the start of class. Do I have that right?**

No, the `teacher` field is meant to leave the explanation out. In the science mapping for `lesson.json`, part of Anthropic's anthropics/k12-teacher-skills repository, `shared.anchor_task` holds the lesson's anchoring phenomenon as an object with two fields:

```
{teacher: <how to present it without explaining it>, student: <what students observe/do>}
```

The `teacher` field describes how to put the phenomenon in front of the class without explaining it. The `student` field describes what students observe or do.